# Test plan for a Safety Cases API client

Before shipping a client for Anthropic's Safety Cases API, which is in beta within the Compliance API, exercise it against the fixtures below. The client lists Safety Cases (items Anthropic sends for investigation and response) and Safety Notices (messages from Anthropic about those cases or the organization).

| Fixture | Expected behavior | Reason |
| --- | --- | --- |
| Empty `data` with `next_page` set | The client requests again, sending `next_page` as `page` | A page can be empty while more pages remain |
| Fewer items than requested, `next_page` set | The client keeps going | Only a `null` `next_page` ends the list |
| A new run after a restart | No old `next_page` is sent | The value works only within one list result |
| Filters or order changed mid-list | The client starts a new list | The API answers the old `next_page` with a 400 error |
| An unfamiliar `policy_categories` value, `enforcement_action` type, close reason, or notice kind | The record is accepted | Anthropic can add any of these |
| An extra field | Parsing succeeds | Anthropic can add fields |
| A notice with `respond_by` set to `null` | No deadline is recorded | `null` means the notice has no deadline |

A notice fixture should carry every field that the API returns:

```json
{
  "type": "compliance_review_notice",
  "id": "rvn_01Jt5Yw2MnQx8VbK4zRcHd6F",
  "organization_id": "abcdef01-2345-6789-abcd-ef0123456789",
  "case_ids": ["rvc_01Hq3Zt8KpWv5NcR2yLbXs7D"],
  "kind": { "type": "response_requested" },
  "created_at": "2026-11-27T18:00:00Z",
  "message": "...",
  "respond_by": "2026-11-30T18:42:07Z"
}
```

If the same parser also reads Safety Notice files, add one more fixture. Remove `type` and `organization_id` from the object above and add `schema_version`, since the file otherwise has the same fields.